Legal at a school-nurse records vendor asks engineering whether getting a health-data contract for the Claude API means a sales process. The answer depends on the terms needed and on the organization's current data arrangement.

HIPAA-ready access, which allows processing protected health information (PHI) under a Business Associate Agreement (BAA), has two setup paths. An eligible organization that accepts Anthropic's standard BAA can enable it self-serve in the Claude Console. One that requires a negotiated BAA works with its account team.

Two conditions can close a path. Self-serve configuration isn't available to an organization with a zero data retention (ZDR) arrangement; the HIPAA Implementation Guide at `trust.anthropic.com/resources` explains how the BAA applies in that case. Both paths are closed if Anthropic has a record that the organization doesn't process PHI. Enablement is permanent and applies to the whole organization.